**Q: I was going to paste my whole financial model validation framework into Claude's custom instructions. Same thing as a skill, right?**

They're different, and your framework belongs in a skill. Custom instructions are general preferences that apply to everything Claude does for you. Skills are specific to certain types of work and activate only when relevant. A rule like "When creating financial models, use this validation framework" applies only to financial modeling, so it lives in a skill.

Skills can also hold far more detail: extensive instructions, complete reference libraries and detailed frameworks that would otherwise clutter your custom instructions. To use Skills in Claude, you need Code execution and file creation turned on.